**Q: Quick one. If Claude Code is covered by zero data retention, that means absolutely nothing gets kept, right?**

Not quite. Claude Code is eligible for zero data retention (ZDR), which keeps prompts and responses from being stored at rest after the API response is returned. One Claude Code setting creates a carve-out: with metrics logging enabled, productivity data such as usage statistics is exempted from ZDR and may be retained.

A broader exception also applies under any ZDR arrangement. Anthropic may retain data where the law requires it or where its automated trust and safety systems have flagged it, and the inputs and outputs of a flagged chat or session may be kept for up to 2 years.